**Catching requests where nobody mentioned @Claude**

People in an intake channel on Slack sometimes post a request without tagging Claude. A weekly rollup, set up as a scheduled routine, can sweep those untagged posts. The rollup is worth adding because the role that deduplicates, answers, and routes requests responds to being tagged. That role is Claude Tag's automatic triage, and the two are meant to be used together.